**Q: Microsoft Foundry with Claude Desktop's Enterprise Admin Console: which auth option, which fields?**

Use **Interactive sign-in**. Sign in at claude.ai, switch to the organization created for your deployment, and open **Organization settings > Desktop 3P > Connection**. Choose Microsoft Foundry as the inference provider, set **Credential kind** to **Interactive sign-in**, and fill in:

- **Entra ID tenant ID**
- **Entra ID client ID**
- **Entra ID sign-in flow**, which is optional

Click **Save changes** to finish. Users authenticate to Microsoft Foundry separately from their Claude sign-in, and because the sign-in is interactive, you have no shared credential to distribute or rotate.